**Which Expo connector tool family fits the task?**

The tools listed for the Expo connector on the Claude marketplace begin with one of four prefixes, and the prefix is a quick guide to where to look.

**Checking how an app behaves on a device: `automation_`.** The Devices feature starts iOS simulators and Android emulators, after which the agent can tap, type, scroll and take screenshots to check the app. The tools are `automation_tap`, `automation_type`, `automation_scroll`, `automation_take_screenshot` and `automation_find_view`.

**Working with builds: `build_`.** Six tools belong here: `build_run`, `build_cancel`, `build_info`, `build_list`, `build_logs` and `build_submit`.

**Querying Expo Observe: `observe_`.** The largest family has ten tools. Three are named for errors (`observe_errors`, `observe_error_breakdown`, `observe_error_occurrences`), two for metrics (`observe_metrics`, `observe_metrics_summary`) and two for events (`observe_events`, `observe_event_names`). The remaining three are `observe_session`, `observe_routes` and `observe_span_names`.

**Handling reviews: `appstore_`.** The store feedback feature reads App Store and Google Play reviews and replies to them, and it reads crashes and TestFlight feedback. Its tools include `appstore_reviews`, `appstore_reply_review` and `appstore_delete_review_response`.

| Task | Prefix | Tools listed |
|---|---|---|
| Tap through a screen on an emulator | `automation_` | 5 |
| Look at a build's logs | `build_` | 6 |
| Query errors or metrics | `observe_` | 10 |
| Reply to a review | `appstore_` | 3 |

The four families add up to 24 listed tools.